A student intern at a small game studio is writing his first Terraform block and worries that the plan will fail because he left out some mandatory setting when looking up the studio's environments. With the `anthropic_beta_environments` data source of the Anthropic Terraform provider (public beta), there is nothing mandatory to forget: its schema lists no required arguments, so an empty block is complete.

Three optional arguments are available when he needs them. `betas` is a List of String with extra values for the `anthropic-beta` header, `include_archived` is a Boolean that brings archived environments into the response, and `max_items` is a Number that caps how many items are fetched.

```hcl
data "anthropic_beta_environments" "minimal" {}

data "anthropic_beta_environments" "tuned" {
  include_archived = true
  max_items        = 10
}
```